**Q: One of my Claude Agent SDK agents only lists directories and reads files. Any easy way to make it cheaper?**

Set `effort` to `"low"`. The `effort` option controls how much reasoning is applied, and `"low"` means minimal reasoning and fast responses. For routine work such as reading files or listing directories, it reduces token usage and cost.

You can set `effort` in the top-level `query()` options for the session. If only one subagent does the routine work, set the `effort` field on its `AgentDefinition`, which overrides the session level. Not every model supports the effort parameter, so confirm that yours does.